# Choosing Among `id`, `display_name` and `latest_version_id`

Each skill returned by the `anthropic_beta_skills` data source, part of the public beta Anthropic Terraform provider, has three read-only strings that could be taken for a way to name it. They serve different purposes.

**To tell one skill from another, use `id`.** It is the skill's unique identifier. The format and length of these IDs may change over time, so a configuration should not depend on a particular pattern or character count.

**To show a skill to a person, use `display_name`.** This is a human-readable label on a single line, with a maximum of 255 characters. It always has a value: when no display name is given at creation, it is derived from the `name` field in the frontmatter of the skill's SKILL.md file. It is not unique, however, and two skills can share one, which makes it unsuitable as a lookup key.

**To find the newest version, use `latest_version_id`.** It holds the ID of the most recent Skill Version, and it is the version that `latest` references resolve to. Since every Skill holds at least one version, this attribute is always set.

| Need | Attribute | Key property |
|---|---|---|
| Identify the skill | `id` | Unique; format and length may change |
| Label the skill | `display_name` | Always set; not unique; up to 255 characters |
| See what `latest` means | `latest_version_id` | Always set |

A map of labels should therefore be keyed by `id`:

```hcl
data "anthropic_beta_skills" "all" {}

output "labels" {
  value = { for s in data.anthropic_beta_skills.all.items : s.id => s.display_name }
}
```